# Allow for all scheduled runs, Always allow, and Allow for 7 days

**Allow for all scheduled runs** in the Claude tab and **Always allow** in the Code tab are the lasting answers to a connector tool prompt in a scheduled task in Claude Desktop on third-party (3P). Under an administrator's time limit, the option reads, for example, **Allow for 7 days**. Choosing one once lets later runs proceed unattended, whereas an approval for a single run ends with it, since each run is a new session. Tools that `toolPolicy` sets to `"ask"` offer no lasting option, so each run in which Claude calls them waits for the user.